Wei keeps running database queries by hand and pasting the results into his chat with Claude. In the Claude Code VS Code extension, a Model Context Protocol (MCP) server removes that step by giving Claude access to external tools, databases, and APIs.

He adds one like this:

1. Type `/mcp` in the prompt box.
2. Click **Add server** in the dialog and enter a name.
3. If the server is a local command, select the stdio transport and enter the command. If it is a URL, select the HTTP transport and enter the URL.
4. Select a scope, then click **Add server** at the bottom of the form.

To confirm it worked, Wei starts a new conversation, types `/mcp` again, and checks that his server shows **Connected**.